A student building a capstone project asks Zoom for an access token, and Zoom replies that the kind of request he is making isn't supported. He guessed at the value naming the authorization method and needs to know which ones work.

The Zoom plugin, a partner-built Claude plugin for building and debugging Zoom integrations, lists this as OAuth error 4705, "Grant type is not supported from token endpoint." The grant type is the value that names which OAuth flow the request uses, and the error means the token endpoint does not support the one sent. The fix is to use a valid grant type against `https://zoom.us/oauth/token`. The plugin's error reference gives these examples:

```
authorization_code
refresh_token
account_credentials
client_credentials
urn:ietf:params:oauth:grant-type:device_code
```

He should replace his guess with the one that matches his app's flow.